A grant-finding agent for a community theater already stops each time its history is summarized. What is missing is the code that decides, at that stop, whether the search has gone on long enough.

The request uses threshold compaction (edit `compact_20260112`, beta `compact-2026-01-12`) with a `trigger` of `TRIGGER_THRESHOLD` input tokens and `pause_after_compaction` set to `True`. At each pause, the Python client bumps its counter, stores the response, and tests its estimate against the budget:

```python
if response.stop_reason == "compaction":
    n_compactions += 1
    messages.append({"role": "assistant", "content": response.content})

    if n_compactions * TRIGGER_THRESHOLD >= TOTAL_TOKEN_BUDGET:
        messages.append(
            {
                "role": "user",
                "content": "Please wrap up your current work and summarize the final state.",
            }
        )
```

With values of 100,000 and 3,000,000, the test passes at the thirtieth compaction. Checking only `stop_reason == "compaction"` misses a pause whose stop reason is `refusal`; looking for the `compaction` block catches every pause.